A bioinformatics developer queries TCGA slide data in Claude and now wants the same access in the terminal, next to his analysis scripts. The Owkin connector, which reaches Owkin's Pathology Explorer agent (Research Use Only), can be used from Claude Code once it is connected in Claude, under Settings > Connectors with his Owkin credentials. He then signs in to Claude Code with that same Claude account. If a different account is active, he switches with:

```
/login
```

After signing in, he restarts Claude Code and runs:

```
/mcp
```

The Owkin connector should appear in the claude.ai section of the list. When it does not show there, he selects Show unused connectors at the end of that section.